**Account-wide limits on Run now and API fires**

**Run now** and setting a one-off task to run again are limited to 100 per hour for your account across Claude Code cloud scheduled tasks. API fires, which start a task through an HTTP POST to its endpoint, have their own limit of 100 per hour per account, counted separately from **Run now**. Over either limit, the action fails until the limit resets. Neither limit has overage. Cloud scheduled tasks are in research preview.